`limit`, as passed to `client.organization.workspaces.list` in the Anthropic Python SDK, is a page size. It doesn't cap how many Claude Platform workspaces come back, because the iterator requests further pages on its own as the loop advances.

```python
import anthropic

client = anthropic.Anthropic()

workspaces = client.organization.workspaces.list(limit=10, include_archived=False)

for workspace in workspaces:
    print(f"{workspace.id}: {workspace.name}")
```

The method calls an Admin API endpoint and needs Admin API credentials, such as an Admin API key in `ANTHROPIC_API_KEY`.